**Do I really have to base64-encode every picture I send to Claude?**

No, base64 is only one of three options. In the beta Claude Messages API (`POST /v1/messages`), an image content block has `type: "image"` and a `source`. That `source` can be a base64 source, a URL source, or a file source. A URL source uses `type: "url"` with a `url` string:

```json
{"type": "image", "source": {"type": "url", "url": "https://example.com/photo.png"}}
```

A file source uses `type: "file"` with a `file_id` string:

```json
{"type": "image", "source": {"type": "file", "file_id": "YOUR_FILE_ID"}}
```

The image block goes in the `content` array of a message, where it can sit next to text blocks.